**We run the same Claude Enterprise MCP tunnel on two clusters. One test tool call succeeded, so are both verified?**

No, each one needs its own evidence. With several clusters or hosts, read the log of `mcp-proxy`, the stack's proxy, on every one, and keep repeating the tool call until each has logged a new line. The exception is a procedure that names the specific install to test.

When you've added another install to an existing tunnel, repeat the test until that install's own log shows `request completed` with status `200` or `202`. On Kubernetes, run this against each cluster within 2 minutes of a call:

```bash
kubectl -n mcp-tunnel logs -l app.kubernetes.io/component=gateway \
  -c mcp-proxy --prefix --tail=-1 --since=2m | grep "request completed"
```